**PE associate here. What does Claude's private equity plugin actually cover?**

The private equity plugin, an add-on in Anthropic's open-source financial services set for Claude, follows a deal from the search through ownership. Before an investment, it sources deals and screens them. During evaluation, it runs due diligence checklists and drafts IC memos, meaning investment committee memos. For companies the firm holds, it monitors portfolio company KPIs.

To use it, first add the financial analysis plugin from the Financial Services marketplace. That one is the core plugin, and it provides the shared tools and data connectors that the private equity add-on uses. Treat an IC memo draft like any AI-generated financial analysis: qualified professionals should review it before it is used to make a decision.